**Q: I heard a team at Stripe moved 10,000 lines of Scala over to Java in just four days using Claude. Is that right?**

Yes, that matches Anthropic's customer case study on Stripe. A Stripe team used Claude models to migrate 10,000 lines of Scala to Java in four days, and the same project had been estimated at ten engineering weeks by hand. The ten weeks is an estimate of manual effort. The case study says "Claude models" without naming which versions were used. The migration also had a downstream payoff: it enabled a newer version of the JDK (the Java Development Kit), which in turn enabled performance improvements that had been stuck behind the manual effort required.